**Receiving batch notifications from the Zoom scribe skill**

To receive notifications about batch jobs, a developer working with the Zoom plugin's scribe skill supplies a callback address. That address has to be public, use HTTPS, and point to an endpoint under the developer's own control. Supplying it is optional. The scribe environment-variable reference, found in the partner-built Zoom plugin within the anthropics/knowledge-work-plugins repository, lists this callback under its webhook variables as `WEBHOOK_URL`.